A knitting-pattern generator writes a chart file in one step and reports it missing in the next. The developer launches a separate process for each command, so every step begins back in the default folder.

The Claude API's bash tool (`bash_20250124`) is designed around a persistent session: the application keeps one bash process alive across tool calls, which maintains environment variables and the working directory. This Python list shows three commands meant for the same session:

```python
commands = [
    "cd /tmp",
    "echo 'Hello' > test.txt",
    "cat test.txt",  # The session is still in /tmp
]
```

The third command finds `test.txt` because the directory change from the first is still in effect. Session state is client-side, so maintaining the shell between turns is the application's responsibility. The generator should start bash once and send every command Claude requests to that process.